Owners and a primary owner appear in the role set of Claude Enterprise organizations, not among the five organization-level roles of Claude Console organizations. Console instead uses `admin`, `billing`, `developer`, `claude_code_user` and `user`. A developer who writes role-management code therefore needs to know which kind of organization it targets. Either kind can be administered programmatically through Claude Platform's Admin API, but the Console role list shouldn't be assumed to describe an Enterprise organization.